**Course-correcting a Claude Code session**

When a Claude Code session needs a correction to its course, the developer steering it has a feature meant for that purpose, which is the rewind menu. Course-correcting this way is one of the steering skills taught in Claude Code in Action, a Claude Academy course for developers moving from single prompts to longer, less supervised workflows.